The `path` input of the Claude API's text editor tool (`text_editor_20250728`) is untrusted model output. Every file operation must stay inside a fixed project root, and the raw value must never be handed to `open()`, `writeFile` or `unlink`. Before executing any command, the application resolves the path to its canonical form with the language's built-in path utilities and confirms it lies within the root. In Python, that means `pathlib.Path.resolve()` followed by `.is_relative_to(root)`. Requests that escape through `..`, symlinks, absolute paths outside the root, or URL-encoded traversal such as `%2e%2e%2f` are rejected.